After several years of monitoring portfolios, a risk manager reads that a large investment firm is building software that forms its own views on exposure. He wonders whether such a system is meant to take over jobs like his.

The system is Millennium's digital risk analyst, which Millennium and Anthropic were co-developing with Claude as of August 2026. Anthropic describes it as an AI teammate, and that description sets out its place in the team. It is meant to work alongside Millennium's risk managers and under their supervision. Its job has two parts: surfacing new risk insights, and forming opinions on risk exposure across asset classes. The analyst is therefore intended to contribute views of its own, while the human risk managers remain the people who oversee it.